**I'm worried. With prefill unavailable on Claude 4.6, won't unnecessary refusals come back? That was my only defense.**

You shouldn't need a substitute trick. Prefill, in which you write the start of the assistant's reply for Claude to continue, was once used to steer around unnecessary refusals. Claude is now much better at refusing appropriately, so clear prompting within the `user` message should be sufficient. Remove the prefilled opener and make the request itself clear. On Claude 4.6 and later models and Claude Mythos Preview, removing it is required anyway, because a request whose last assistant turn is prefilled returns a 400 error. Earlier Claude models still support prefills.